**Q: My harness has no concept of skills. How do I get on-demand loading so I can fold a subagent?**

A: You add it, and Anthropic's single-agent-loop-kit describes a small design for that. During a fold, the subagent's knowledge becomes a skill, which goes wherever the main agent loads skills from. If the harness has no way to load skills on demand, the fold step adds two pieces. The system prompt lists each skill's name and description. The agent also gets a `load_skill` tool, which returns the body of the skill. The kit's file `templates/skill_loader.py` shows this pattern in about forty lines.